A youth soccer coach has allowlisted several chats for his Claude Code assistant and wants it to catch up on what was said, first across all of them and then in one busy group. The iMessage plugin exposes the `chat_messages` tool for this.

`chat_messages` fetches recent history as conversation threads. Each thread is labelled **DM** or **Group**, lists its participants, and then shows timestamped messages, oldest first. The default is 100 messages per chat.

Scope depends on `chat_guid`, the identifier of a chat. When the assistant omits it, the tool returns every allowlisted chat at once, which covers the coach's overview. Passing a `chat_guid` drills into that single chat. Because the tool reads `chat.db`, the Messages database, directly, it draws on the full native history.